Two colleagues have different worries about Claude Code. Omar thinks he is burning tokens needlessly, and Sofia has to explain to her manager why the usage is worth paying for. Two plugins read the same session transcripts but answer different questions. Omar wants `session-report`, which answers "where am I wasting tokens" by looking at cache hit rates and expensive prompts, then hands him a list of optimizations to make his usage cheaper. Sofia wants `receipts`, which answers "was this worth it": what shipped, in which projects, against what spend. She installs it with `/plugin install receipts@claude-plugins-official` and runs `/receipts` to get her report.